**Q: I attached a memory store to my session. How do I find out where it shows up inside the agent's container?**

Read it from the session object. In Claude Managed Agents (public beta, so the API may change before general availability), a memory store is a named container of text files that appears as a directory in the agent's environment. The object returned by `client.beta.sessions.create(...)` reports the location. With the Python SDK, loop over `session.resources`, keep the entries whose `type` is `"memory_store"`, and read `mount_path`:

```python
session = client.beta.sessions.create(
    agent={"type": "agent", "id": agent.id, "version": agent.version},
    environment_id=environment.id,
    resources=[
        {
            "type": "memory_store",
            "memory_store_id": store.id,
            "access": "read_write",
        }
    ],
)

for resource in session.resources:
    if resource.type == "memory_store":
        print(f"Mounted at {resource.mount_path}")
```

Here `agent`, `environment` and `store` are objects you created earlier. The printed path follows the pattern `/mnt/memory/{store-name}`.